**Is "too large" the same thing as "too long" in Claude API errors? I've seen both and can't work out whether they're one limit.**

They are two errors with separate triggers. HTTP 413 with type `request_too_large` means that the request body exceeds the maximum size, or that its image data is too large. HTTP 400 with type `invalid_request_error` and the message `prompt is too long` means that the input goes beyond the model's context window, the amount of input the model can take in. A handler that watches only one status code will miss the other case. Since 400 `invalid_request_error` also covers things like malformed JSON and missing parameters, check the message text for `prompt is too long`. Neither error is retryable as sent.